`/ultrareview --post` changed its behavior in Claude Code 2.1.269. The command now posts the pull request (PR) comment directly once the findings arrive, and it prints the link to that comment. Before this change, it started a second cloud session in order to post the comment.

```
/ultrareview --post
```